Before a morning meeting, a production lead reads that her operations page has been refreshed and wonders whether she can rely on that word. The Claude for Manufacturing plugin's `live-dashboard.md` sets a strict condition. A skill is to say "updated" only when the publish call returned a URL in that same run. An intended publish does not count, an attempted one does not count, and neither does yesterday's update. The stated reason is that a plant person who reads "updated" stops checking, so the word has to be true every time it is printed. The reporting line names the dashboard and the URL:

> *Updated **Fairview: Operations Command Center** — `<url>`. Private to you until you share it.*